**Telemetry variables for the self-hosted Agent Proxy**

`OTEL_EXPORTER_OTLP_PROTOCOL` and `OTEL_EXPORTER_OTLP_ENDPOINT` are the variables to set when Claude Code sessions behind the self-hosted Agent Proxy (public beta) export telemetry. Set the first to `http/protobuf`, since the `grpc` export fails through the proxy, and set the second to your collector's HTTP endpoint:

```
OTEL_EXPORTER_OTLP_PROTOCOL=http/protobuf
OTEL_EXPORTER_OTLP_ENDPOINT=<your collector's HTTP endpoint>
```

Then allow `POST` to the collector's host and port in a Claude Tag bundle (a named set of access) that applies to those sessions.